A greenhouse-monitoring startup exports sensor readings to `data.csv` every night. Its developer wants an agent to examine the export, and the first problem is getting the file off the server and onto Claude Platform with some handle to refer to it by.

The Files API does this, and it is the first step in supplying a file to a Claude Managed Agents (beta) session. With the Python SDK:

```python
file = client.files.upload(file=Path("data.csv"))
print(f"File ID: {file.id}")
```

The returned object's `id` is the handle. When the developer creates the session, that value goes in the `file_id` field of a file resource, which is an entry telling the session to mount the file in its sandbox: `{"type": "file", "file_id": file.id}`. Sessions on Amazon Bedrock differ, because they obtain files without the Files API.